A sales trainer at a software reseller is preparing representatives to discuss AI agents with customers ranging from startups to very large corporations. He wants to tell them which objection is likelier from which kind of buyer.

Two figures in the 2026 State of AI Agents Report move in opposite directions as companies grow. Among challenges encountered or anticipated in deploying AI agents, security or compliance concerns were cited by 36% of startups and small and mid-sized businesses (SMBs), 40% of mid-market companies and 44% of enterprises. Cost of implementation was cited by 48% of startups and SMBs, 43% of mid-market companies and 40% of enterprises. Cost thus outweighed security among the smallest respondents, and security outweighed cost among enterprises. The report notes that barriers call for different strategies depending on an organization's size and maturity.